Switching an app from `claude-opus-5-6` to `claude-sonnet-4-6` or `claude-haiku-4-5-20251001` doesn't make its refusal handling unnecessary. A safety classifier can stop a streamed response whichever Claude model produces it, so the check belongs in the stream handler, with no condition on the model name. That holds for Messages API streams and for Managed Agents sessions, the latter in beta and listed only for the Claude API and Claude Platform on AWS. The behavior, called streaming refusals, applies to all models wherever it is offered.